If session creation is rejected for a Managed Agents session on Claude Platform on AWS, one thing to check is whether the request pairs a self-hosted environment with a memory store. That combination isn't allowed there, and the refusal comes at session create. Cloud environments carry no such limit, so an agent on Claude Platform on AWS that needs a memory store should run its session on a cloud environment.